Raw audio from a Zoom bot in Docker depends on two things that are required even when the environment is headless: installed audio packages and a config file. The packages are `pulseaudio` and `pulseaudio-utils`. The file is `~/.config/zoomus.conf`, and it contains:

```
[General]
system.audio.type=default
```

The Zoom plugin's `meeting-sdk/linux` skill in anthropics/knowledge-work-plugins marks this requirement of the Zoom Meeting SDK for Linux as critical, and it ranks PulseAudio as the #1 issue for raw audio in Docker.